The Webex Suite MCP, offered to Claude users through the Webex for Claude marketplace listing, has five tools for Vidcast videos:

```
vidcast-get-video-highlights
vidcast-get-video-transcript
vidcast-list-my-videos
vidcast-list-shared-with-me
vidcast-search-videos
```

They accompany the Vidcast features that the listing describes, which are browsing one's own videos, finding shared content, searching org-wide Vidcasts, and getting transcripts or highlights from any video.